**Q: Our Zoom RTMS app already has the meeting scopes. Those should cover webinars too, shouldn't they?**

Webinars have their own scopes. For a General App using Realtime Media Streams (RTMS), the Zoom plugin's `zoom-rtms` skill lists four to add when webinars are involved:

- `webinar:read:webinar_audio`
- `webinar:read:webinar_video`
- `webinar:read:webinar_transcript`
- `webinar:read:webinar_chat`

They mirror the meeting scopes, such as `meeting:read:meeting_audio`, one each for audio, video, transcript and chat. Each is marked "if using webinars", so a meetings-only app does not need them. You find them under Scopes -> Add Scopes by searching for "rtms".